**Q: We've been asked to price a part unlike anything we've made before. What does Claude for Manufacturing base the hours on?**

For a genuinely new part with no comparable earlier job, the quote-build skill tells Claude to say so clearly and not to produce a confident number from nothing. Hours come from the hours ladder, the ranked list of sources in `hours-ladder.md`, whose top two rungs are a current-revision routing and recorded closed-job actuals. For a new part, Claude uses hours from the confirmed geometry estimate where one exists (rung 3), and first principles only where there is nothing better (rung 4). Either way, each operation is labelled with its rung and names what would firm it up, and the split between setup and run hours is kept.